The forecast function behind a dog-walking marketplace cannot run without a city. Its developer tried to convey that by writing "needs a city, text only, mandatory" in the system prompt, and wants a structured way to spell out what the function accepts.

In Claude tool use on the Messages API, a tool definition describes its arguments in `input_schema`, whose `type` is `"object"`. Each parameter gets an entry under `properties`, with its own `type` and `description`. A separate `required` array lists the names of the mandatory parameters. In a raw HTTP request to `claude-opus-5-6`, the entry in `tools` reads:

```json
{
  "name": "get_weather",
  "description": "Get current weather for a location",
  "input_schema": {
    "type": "object",
    "properties": {
      "location": {"type": "string", "description": "City name"}
    },
    "required": ["location"]
  }
}
```

All three prose demands have a place here: `"City name"` explains the meaning, `"string"` sets the kind of value, and `["location"]` marks it mandatory.